An executive assistant prints the folder for each client meeting at a wealth firm. The adviser has started using Claude for preparation, and the assistant needs to know which documents to expect and in what file type.

The final step of the `client-review` skill, named Output, lists five deliverables. The skill belongs to the `meeting-prep-agent` plugin in Anthropic's `anthropics/financial-services` GitHub repository. It produces:

- a one-page client review summary, in Word or PDF
- a performance table with benchmarks
- an allocation pie chart showing current vs. target
- recommended action items
- a meeting agenda

The skill fixes a length and format only for the summary, which is one page in Word or PDF. Because the repository's README says that every output is staged for human sign-off, the assistant waits for the adviser's review before putting the five items in the folder.